**What comes back after archiving a dream?**

*Does the Claude API's archive call for dreams return just an acknowledgment, or something I can parse?*

You get the dream itself. A successful (200) call to `POST /v1/dreams/{dream_id}/archive` returns a `BetaDream` object, which describes the asynchronous job that reorganizes a memory store. The example response has these fields:

- `id`, `type` (`"dream"`) and `status`
- the timestamps `created_at`, `ended_at` and `archived_at`
- `error`, containing `message` and `type`
- `inputs`, `outputs` and `output_behavior`
- `instructions` and `session_id`
- `model`, containing `id` and `speed`
- `usage`

The Dreams API is in research preview, so parse with the expectation that this shape may change without a deprecation period.